# Worked Example: From Extracted Statements to Tabs 3 and 4

Suppose an analyst uploads a Confidential Information Memorandum (CIM) and asks Claude for a data pack, using the datapack-builder skill from the Investment Banking plugin in Anthropic's financial-services GitHub repository.

**Extraction.** The skill directs Claude to take the historical income statement data, the year-end or quarter-end balance sheet snapshots and the cash flow statement from the CIM, plus management projections if available. Every page reference is noted for traceability.

**Tab 3, Balance Sheet.** The snapshots are sorted into five groups showing financial position at period end:

- Current assets: cash, accounts receivable (AR), inventory, prepaid, other
- Long-term assets: property, plant and equipment (PP&E), intangibles, goodwill, other
- Current liabilities: accounts payable (AP), accrued expenses, current portion of debt, other
- Long-term liabilities: long-term debt, deferred taxes, other
- Shareholders' equity: common stock, retained earnings, other

The tab must include a working capital calculation and verify that Assets = Liabilities + Equity.

**Tab 4, Cash Flow Statement.** Operating cash flow comes first, and the indirect method is preferred. Capex (capital expenditure), acquisitions and asset sales go under investing cash flow. Debt issuance or repayment, equity and dividends go under financing cash flow. The tab also shows net change in cash and the beginning and ending cash balances.

**Connecting the statements.** Claude is told to link Tab 4 to the income statement and the balance sheet where possible. The tab shows how net income reconciles to operating cash flow, and its labels make plain which lines are uses of cash (outflows) and which are sources (inflows).